**Q: Claude Opus 5.6 would only be giving advice in my setup, while a smaller model does the real work. Its retention rule shouldn't apply then, right?**

It does apply. Claude Opus 5.6 is a Covered Model, and Covered Models require 30-day data retention unless your organization qualifies to use them with zero data retention. The role doesn't change that. With the advisor tool (beta), where an executor model consults an advisor model mid-generation, naming a Covered Model as the advisor brings the same requirement.

So look at the advisor as well as the executor when you check retention. A request with Opus 5.6 advising fails if your organization or workspace doesn't meet the requirement.